**Since progress updates on Claude Platform are still in beta, I take it they're excluded from ZDR?**

They aren't excluded. Progress updates, the short notes that Claude writes between tool calls, are eligible for zero data retention (ZDR) while in beta. The eligibility carries one condition: restrictions apply to Covered Models, so check whether the model you plan to use is in that group.

The feature itself runs on the Messages API with select models, including Claude Fable 5.2 and Claude Opus 5.6. You show the notes by setting `thinking.display` to `"updates"` and sending the `thinking-display-updates-2026-08-18` beta with each request.